# Reference card: EFS storage fields in the Admin API, by language

A platform that offers Enterprise Frontier Safeguards (EFS) to its customers can turn it on for an existing workspace with the Admin API. One request does the whole job: it attaches the bucket and turns off Human Review together. The request names the same bucket in two fields.

| Language | Safeguards field | Transcripts field |
| --- | --- | --- |
| Base name | `safeguards_storage` | `transcripts_storage` |
| Java, PHP | `safeguardsStorage` | `transcriptsStorage` |
| C#, Go | `SafeguardsStorage` | `TranscriptsStorage` |

**Console equivalent.** On the workspace's **Data retention** page in the Claude Console, choose **Enterprise Frontier Safeguards**, set your bucket in both storage settings, add your key if you use one, and save. A question about end users, if it appears, gets the answer you would give when creating an EFS workspace.

**Where the request falls in the sequence.** It's the last of three steps:

1. Check what turning on EFS changes. For a workspace that carries traffic, also check when Access Transparency turns on.
2. If there's traffic, get the customers' user profiles approved, send their IDs, and move unrelated traffic elsewhere. After EFS is on, Anthropic can refuse a request that lacks an approved ID.
3. Turn on EFS.

**What follows the request.** Access Transparency, the Compliance API record of access to your data by Anthropic personnel, may take up to 2 hours to begin recording, and access in that window might get no record. On a workspace with live traffic, requests sent shortly after it turns on can remain uncovered for as long as they're kept. Moving that traffic to a new workspace avoids the lasting gap, though a new workspace created with EFS on can still see the 2-hour delay.